**The blank in the middle of the link**

Aiko is founding a tutoring company. Every web link to her new agent has a slot for which area of her account it lives in, and she doesn't know what belongs there.

That slot is the `<workspace>` segment of Console links for Claude Managed Agents, as in:

```
https://platform.claude.com/workspaces/<workspace>/agents/<AGENT_ID>
```

The launch-your-agent Claude Code skill tells Claude to use `default` until the workspace is known. That value resolves when the API key lives in the default workspace. Otherwise, Claude is to add a one-time note telling the founder to switch workspaces with the picker, and that Settings → API Keys shows which workspace the key belongs to.

The guessing ends as soon as Aiko pastes any Console URL into the conversation. The skill has Claude lift the workspace ID from that URL and use it in every link after.